Imagine a self-hosted Claude Managed Agents worker (beta) that takes an item off the queue and then hangs before acknowledging it. Normally that gap is brief, because the worker helpers acknowledge every item ahead of processing it. A hang leaves the item counted as claimed but unacknowledged, so the count stays non-zero across repeated reads of the queue stats. The field to alert on for that sustained value is `pending` (`Pending` in C# and Go).